"Make the sofa green too," a customer writes while an interior design app is paused for a slow room mockup.

With async tools on the Claude API, on a model that supports them, a user message ends the hold on Claude's call to the wait tool. The app sends one `user` message containing the wait answer, any late results (outputs of earlier slow calls), and the customer's text in last place.

If the mockup call stays running, Anthropic recommends extending the wait answer's `content` with a space followed by this text:

```text
If a message from the user follows that you have not answered and it needs a tool call, make that call now. Otherwise write your reply in a response with no call, even if you can only say that the work is still running. Do not call wait in that response.
```

After a 25-second hold with no late result, that text follows `No news. The wait ended after 25 seconds.`